**Q: Claude's Miro connector only works on boards that already exist, correct?**

No. The Miro connector on the claude.com marketplace also lets Claude build new Miro boards from scratch, and this is one of the key use cases on its listing. Claude can generate what the listing calls "ready-to-run layouts" for retros (retrospective meetings), sprint planning and product strategy. Those layouts are assembled from frames, sticky notes, cards, tables, docs and images. Someone preparing a sprint planning meeting could therefore ask Claude for a new board and receive a layout made of those elements. Summarizing existing boards is a separate use case of the same connector.